After adding a hook to his organization's Claude Code settings, an administrator named Oluwaseun opens the **Desktop usage** page, sees a recent settings download for every developer, and starts drafting a note that the rollout is finished.

That conclusion goes further than the data. In a Claude Desktop third-party (Desktop 3P) deployment with usage analytics on, an entry in the **Claude Code in terminals and IDEs** column of the **Team** table shows one thing: Claude Code received the organization's settings. It doesn't show that those settings apply on the member's computer, and it doesn't show that a hook ran. Oluwaseun can use the column to spot members with no recorded download, but he needs to check the settings and hooks separately before confirming they work.